A profile change for an Enterprise Frontier Safeguards (EFS) end customer on Amazon Bedrock amounts to a full repeat of onboarding. The user profile identifies the end customer to Anthropic and is linked to that customer's Bedrock project, and a linked project can't move to another profile. The platform therefore creates a new profile and a new project together. The profile shouldn't change in the first place. Where a change can't be avoided, it must not happen more than once in any 30-day period.